**Published chat artifacts after an upgrade to Team**

The public link of a published chat artifact survives a move to the Team plan. "Publish" is the sharing option for legacy Claude artifacts (made in a chat) on Free, Pro, Max, and Ultra plans, while Team plans show "Share & copy link" instead. If you published an artifact before upgrading to Team, its public link keeps working after the upgrade.